Mei works at an agricultural analytics company that runs on Google Cloud. She wants the history of a crop-report agent and is adapting a friend's AWS command, but she cannot work out where her project and workspace should go.

On Google Cloud (Anthropic managed), the List Agent Versions endpoint (beta, Managed Agents) takes both in the URL path, ahead of `/invoke/v1/agents/$AGENT_ID/versions`:

```bash
curl https://claude.googleapis.com/v1/projects/$ANTHROPIC_GOOGLE_CLOUD_PROJECT/locations/global/workspaces/$ANTHROPIC_GOOGLE_CLOUD_WORKSPACE_ID/invoke/v1/agents/$AGENT_ID/versions \
    -H 'anthropic-version: 2026-10-21' \
    -H 'anthropic-beta: managed-agents-2026-04-01' \
    -H "Authorization: Bearer $(gcloud auth application-default print-access-token)"
```

The host is `claude.googleapis.com` and the location segment is `global`. Authentication is a bearer token printed by `gcloud auth application-default print-access-token`. Mei drops the SigV4 options, and she moves the workspace ID out of the `anthropic-workspace-id` header that the Claude Platform on AWS command uses and into the `workspaces/` segment of the path.